An open-source maintainer named Bjarne wants a bug check on everything he has changed since tagging `v2.0.0`. His plan was to create a temporary branch at that tag purely to have something to compare against.

He can skip the temporary branch. Ultrareview, the research preview in Claude Code that runs reviewer agents in a cloud sandbox, takes a base argument after `/code-review ultra`. Besides a branch name, that base can be a commit id or a tag:

```text
/code-review ultra v2.0.0
```

The review then covers the changes on his branch since that commit. A commit id works the same way, so if he later wants to check only the work done after a particular commit, he passes that commit's id in place of the tag. Like any ultrareview run, this needs a claude.ai sign-in.